# Code review: a live session viewer on the Claude Agent SDK for Python

The viewer should show an Opus 4.7 session as it happens, including hook activity, server-run tools and permission prompts. The submitted configuration was:

```python
from claude_agent_sdk import ClaudeAgentOptions

options = ClaudeAgentOptions(session_store_flush="batched")
```

**1. Flush mode.** The viewer tails a `SessionStore`, the adapter that receives the mirrored transcript. Change the value to `"eager"`. Version 0.1.73 added this option, and `"eager"` sends frames to `SessionStore.append()` in near-real-time instead of waiting for the end-of-turn flush. It also supports cross-process resume and crash durability.

**2. Hook activity.** Set `include_hook_events` (version 0.1.74, equivalent to TypeScript's `includeHookEvents`). The CLI then emits events such as PreToolUse, PostToolUse and Stop, and the message stream yields them as `HookEventMessage`.

```python
options = ClaudeAgentOptions(
    session_store_flush="eager",
    include_hook_events=True,
)
```

**3. Server-executed tools.** Render `ServerToolUseBlock` and `AdvisorToolResultBlock`. Version 0.1.65 introduced these content block types for calls such as `advisor` and `web_search` and for their results, which the SDK had silently dropped until then.

**4. Thinking panel.** As of version 0.1.65, Opus 4.7 defaulted to `"omitted"`. That release added `display` to the `ThinkingConfig` types, passed to the CLI as `--thinking-display`, so callers could override the default and receive summarized thinking text.

**5. Permission dialog.** Build it in the `can_use_tool` callback from `ToolPermissionContext`, which gained `title`, `display_name`, `description`, `decision_reason` and `blocked_path` in 0.1.74 for richer prompts.